**Where a URL like auth.abc123.tunnel.anthropic.com comes from**

In `https://auth.abc123.tunnel.anthropic.com`, the first label, `auth`, is the name of an MCP tunnel route, and the rest is the tunnel domain that claude.ai displays on the tunnel's page. No port appears in it. Claude Enterprise uses a hostname of this form to reach an OAuth authorization server through the tunnel, and no connector has to be added for that route. Whether you go on to publish split metadata or to set Tunnel OAuth configuration, this authorization server route is required, and just one of those two methods follows it.